**The published Claude Opus 5.6 system prompt**

The system prompts area of the Claude Platform release notes has a page for Claude Opus 5.6. On it, Anthropic publishes the system prompt that this model uses on claude.ai and in the Claude apps. Those two surfaces are the stated scope of the prompt. The page's address is https://platform.claude.com/docs/en/release-notes/system-prompts/claude-opus-5-6, which ends in the model ID `claude-opus-5-6`.